How does a developer stop an agent built with Claude Managed Agents from browsing beyond approved sites? Each web tool gets its own list of hosts, so search and fetch can be restricted differently. Three rules apply here and not in the Messages API: 64 domains at most per list, ASCII characters only, and no paths in domains for fetching. The list goes into `allowed_domains` or `blocked_domains` on the `web_search` or `web_fetch` entry of the agent toolset. This Managed Agents support is in Beta and needs the `managed-agents-2026-04-01` header.